An onboarding guide, a slide deck and a pricing spreadsheet all sit in Google Drive, and Amara, who trains new support staff at a software company, needs them in another language for a team abroad. None of it is app code.

The General Translation connector handles these formats as well. General Translation is an AI localization platform for software teams, and its connector lets Claude translate Google Docs, Slides and Sheets through the Google Drive integration. Amara's three files match those three types: the guide is a Doc, the deck is in Slides and the spreadsheet is a Sheet. She asks Claude for the translations in a conversation. Two of the connector's tools relate to this integration by name: `get_google_drive_context` and `get_google_drive_translation_status`.